**Safety by Design for Generative AI**

Safety by Design for Generative AI is a publication from Thorn and All Tech Is Human. It contains principles and practical mitigations for preventing child sexual abuse across three phases of an AI product: develop, deploy and maintain. Anthropic is a signatory, and it encourages developers building on its models to consider the principles when designing their own safeguards. Anthropic does not require any specific vendor or program.